The knowledge-wiki quickstart, titled "Knowledge wiki with a dynamic workflow", lives in `managed-agents/knowledge-wiki` of the anthropics/claude-quickstarts GitHub repository. It reads a corpus of documents once and files what it finds into a knowledge wiki, which is plain markdown kept in a Claude Managed Agents memory store. Questions are then answered from that wiki. The project is a tutorial written for developers whose agents answer repeated questions over a slow-changing set of documents, and it is meant to be run once on its worked example before being pointed at another corpus.